**An organization's mod is skipped, refused or not loaded**

Several symptoms in Claude Code share one cause: an organization's mod (a plugin running code inside Claude Code) is passed over by `prependPlugins` or `appendPlugins`, refused under `allowManagedModsOnly`, blocked from loading by `allowManagedHooksOnly`, or found running among users' mods. Claude Code is treating the plugin as a user's even though managed `enabledPlugins` turns it on, which happens, for instance, when a directory plugin fails one of its conditions. The explanation is in the user's debug log, on the line that begins with the plugin's id and `is enabled by managed settings, but`.